**Decision guide: which escalation status block to write**

The `stakeholder-summary` skill, part of the commercial-legal plugin in Anthropic's claude-for-legal repository, has Claude report whether the approvers named in a contract review have actually been routed to. N is the number of approvers the review named, and M is the number of drafts produced by the routing skill `escalation-flagger`. The result decides the form of the block, which normally sits above the action checklist and below the paragraph describing the catch in the contract.

**Some approvers remain unrouted.** Claude uses the full template, giving each missing approver one line on the finding that named them:

```markdown
**Escalation status:** [M] of [N] escalation targets routed. The following have not been routed and require action:
- [Approver name] — [one line on the finding that named them]
- [Approver name] — [one line]
```

**Every approver has been routed.** One line is enough:

```markdown
**Escalation status:** [N] of [N] escalation targets routed.
```

**Approvers were named but the folder holds no drafts.** Claude sets M = 0 and lists all N approvers as unrouted. In the skill's words, "That is the finding."

**The review surfaced no escalations.** The block is left out altogether.

**The stakeholder-facing summary has to stay narrow.** The reconciliation can move into a "routing status" footer or an attached note. Moving it is permitted and dropping it is not, because the skill holds that a summary implying routing is complete when it is not is worse than having no summary.